Rafael is designing a job system in which agents drop off finished work on a Model Context Protocol (MCP) server, remove old items and pull down large audio files. Searching for prior art, he finds method names in two different proposals and wonders whether they belong to one plan.

They are separate SEPs, or MCP proposals, that both extend the Resources primitive. SEP-2571, Resource Submission for Agent Coordination, proposes `resources/create` and `resources/delete`, which match his drop-off and cleanup steps. SEP-2532, Resource Streaming for Binary Content Delivery, proposes `resources/stream`, which relates to his audio downloads.

The MCP Filesystems Working Group has the job of connecting them: its charter aims to reconcile the proposals that extend Resources into one coherent design. All three method names are proposed ones, so Rafael should treat them as input to that design and not as settled parts of MCP.